# Decision guide: how to open a task in Claude Code

Two questions decide how a request to Claude Code should begin: how many files the change will reach, and whether you already know which ones.

## How far does the change reach?

*More than a couple of files.* Start in plan mode, where you ask Claude for a plan and review it before any work is carried out. A wrong assumption is caught at this stage, before it spreads into something like a twelve-file diff. Adding rate limiting to a public API is the kind of task that calls for it. To get there, press Shift+Tab two times. The first press enters acceptEdits, and plan mode is the second stop in the cycle.

*One or two files.* The plan-first recommendation is aimed at bigger tasks, so you can make the request directly.

## Do you know where the code is?

*Yes.* Name the file. Claude would be able to find it by searching, but pointing at it is faster and spends fewer tokens. Write `@` immediately before the path:

```text
Fix the login bug in @src/auth/login.ts
```

*No.* Describe what you want and let Claude search the codebase on its own.

## Summary

| Situation | First move |
| --- | --- |
| The task touches more than a couple of files | Shift+Tab twice for plan mode |
| You pressed Shift+Tab once | You are in acceptEdits; press it again for plan mode |
| You know the relevant file | Reference it as `@path/to/file` |
| You do not know the relevant file | Let Claude search for it |